Requests that tune sampling and requests that hand over a JSON schema as a plain dict are the ones whose parameters stop working when a project moves from 0.x to 1.x of the `anthropic` Python SDK. To find them, search the call sites for four keywords: `temperature=`, `top_p=`, `top_k=` and `output_format=`. The first three were removed as arguments of the Messages methods. The last one is a break only where a raw dict or TypedDict follows it, and that schema now goes in `output_config={"format": {...}}`.